While filling in an internal wiki table of the APIs behind a hotel-review aggregator, a developer copies each feature's published data-handling status into its row. For the timer-driven agent that summarizes reviews overnight, she is unsure whether the HIPAA column has its own value or follows the parent product.

It follows the parent. The overnight job is a scheduled deployment, a beta sub-feature of Claude Managed Agents (header `managed-agents-2026-04-01`) that starts agent sessions on a cron schedule. Managed Agents is not eligible for HIPAA, and that status applies to all Managed Agents sub-features, scheduled deployments included.

Her table also has a column for endpoints. The applicable ones for Managed Agents data handling are:

- `/v1/agents`
- `/v1/sessions`
- `/v1/environments`

The row therefore reads "Not eligible", with those three paths beside it.